`injection_location` on a Claude Managed Agents `environment_variable` vault credential disables substitution in a location without removing anything from that location. Sandbox code holds an opaque placeholder in place of the secret. If that placeholder appears in a disabled part of the request, it is neither substituted nor stripped, and the third party receives the literal placeholder string. With the setting below, a placeholder written into the body goes out unchanged.

```json
"injection_location": { "header": true, "body": false }
```